# How much to put in an Agent Skill

In the Agent Skills open standard, a skill's instructions live in a file named `SKILL.md`. When the skill activates, the whole body of that file enters the agent's context window, where it shares space with the conversation history, system context and any other active skills. Length therefore has a cost.

A skill that tries to be comprehensive can do more harm than good. The agent has trouble picking out the parts that matter, and instructions written for some other situation can send it down unproductive paths on the task at hand. Short, stepwise guidance with one working example tends to produce better results than exhaustive documentation. An author who notices that the draft is turning into a catalog of every edge case should ask whether the agent's own judgment would handle most of those cases better.

The Agent Skills specification recommends a ceiling for `SKILL.md`: under 500 lines and under 5,000 tokens, limited to the core instructions that the agent needs on every run. Some skills legitimately need more than that. In those cases the detailed reference material goes into separate files, in `references/` or a similar directory.

This arrangement supports progressive disclosure, in which the agent loads context on demand rather than up front. It works best when `SKILL.md` states the condition for opening each file. Compare two pointers:

- Generic: "see references/ for details."
- Conditional: "Read `references/api-errors.md` if the API returns a non-200 status code."

The second is more useful because it names both a file and the moment when that file becomes relevant.